**Q: How do I control which plugin marketplaces people in our Claude organization can add? I only see settings for Claude Code.**

Those are the right settings. An Owner or Primary Owner sets the lists in Claude Code managed settings, and they also apply in Claude and Claude Cowork. In Organization settings, find Managed settings, click "Manage," and add one or both of these keys to the JSON:

- `strictKnownMarketplaces`, an allow list
- `blockedMarketplaces`, a block list

Then click "Add settings" or "Update settings." Two details deserve care. Allow list matching is case-sensitive, so type your GitHub organization name exactly as GitHub shows it. Also, a source that appears on both lists is blocked.